A subtitle-polishing tool for an indie film festival reads a home-made `target.json` to decide where its Claude requests go. The developer's terminal experiments don't read that file, so the two drift apart.

Claude Models on Google Cloud (Anthropic managed), the Claude API reached through a Google Cloud project, has a shared mechanism. Both the beta SDK client and the `ant` CLI, the command-line alternative to an SDK, pick up two environment variables:

```bash
export ANTHROPIC_GOOGLE_CLOUD_PROJECT="my-project-id"
export ANTHROPIC_GOOGLE_CLOUD_WORKSPACE_ID="wrkspc_01AbCdEf23GhIj"
```

The first holds the Google Cloud project ID. The second holds the workspace ID, which starts with `wrkspc_` and appears in the Claude Console under **Settings > Workspaces**.

One exception applies: an `ant` version without support for this offering ignores both variables, so the developer updates the CLI to the latest version before relying on them.